Nadia edits a cooking website and has room for only three new articles next month. She has Search Console Insights data on groups of queries from generative AI features, but her writers keep asking how many people search each topic, and she has no exact counts to give them.

The Automations.app AEO & AI Overview Optimizer plugin includes `aio-insights-query-opportunity` for choices like this. The skill prioritizes editorial opportunities from three inputs: supplied Search Console Insights generative AI query groups, impression-share buckets and business relevance. It does so without inventing exact search volumes. Nadia supplies her query groups and their impression-share buckets, and explains which topics matter to the business. What the skill works toward is a priority among her article ideas, and the writers' request for precise search counts is not answered with made-up numbers.